**Does the deployment type alone decide how I print the CA fingerprint for an MCP tunnel in Claude Enterprise? My checklist says "Helm or Docker Compose?" as step one.**

Move that question to step two. On release 3.0.0 or later, first ask whether the install uses your own server certificate. If it does, the deployment type is irrelevant: locate the `ca.crt` of the certificate authority (CA) that signed the deployed `tls.crt`, and run this from its directory.

```bash
openssl x509 -in ca.crt -noout -fingerprint -sha256 | cut -d= -f2 | tr -d : | tr A-F a-f
```

Only when the install has no server certificate of yours does the deployment matter. Helm installs then read `ca.crt` from the `mcp-tunnel` secret, and Docker Compose installs read `data/ca.crt` in the deployment directory. Before 3.0.0, your Anthropic account team supplies the fingerprint.